A photographer's portfolio helper is supposed to submit images to contest websites. Claude fills in the text fields, but it never attaches the picture, and the developer wonders what is missing from this Messages API `tools` entry:

```json
{ "type": "browser_toolset_20260801" }
```

Nothing is wrong with it. This entry is the browser use tool, and it declares 31 member tools, the individual actions such as `navigate` and `left_click`. By default Claude gets 27 of them. The other four, `javascript_exec`, `file_upload`, `read_console`, and `read_network`, are disabled and appear only when you enable them.

Attaching an image calls for `file_upload`, so this product has a reason to turn that one on. For security, `file_upload` and `javascript_exec` should stay disabled unless needed, which means the portfolio helper leaves `javascript_exec` off.